**I heard JWT is deprecated at Zoom, but my understanding is that this only means the Marketplace app type and not JWT signatures in general. Do I have that right?**

Yes. The `build-zoom-rest-api-app` skill in the Zoom plugin for Claude draws exactly that line: the JWT *app type* on the Zoom Marketplace is deprecated, while JWT token signatures are not what the deprecation covers. In place of the JWT app type, the skill says to use Server-to-Server OAuth, which it lists as the authentication flow for backend automation. Its file `concepts/authentication-flows.md` covers the OAuth options for the Zoom REST API, including Server-to-Server.